# Troubleshooting: People Can't Sign In to Claude for Government

**Who fixes this:** a tenant administrator, starting from **Settings > Readiness** in the Claude for Government tenant admin portal. Match the symptom to a readiness check below.

**Symptom: people without an account are turned away.**
Look for an unfinished **Add a routing rule** check. Until at least one routing rule points at an active organization, anyone who doesn't yet have an account is turned away. Add the rule under **Routing rules**. A tenant with no active organization needs one created on the **Organizations** page first.

**Symptom: people report that they tried to sign in and couldn't get in.**
The **Review sign-in failures** check means that people attempted to sign in and were turned away. You clear it under **Unplaced users**.

**Symptom: sign-in attempts are refused and Readiness mentions an email attribute.**
The check named **Fix the identity provider's email attribute** means that attempts were refused because your identity provider didn't send an email address. There are two places to make the correction: the identity provider's own sign-in configuration, or **Attribute mapping**.

**Symptom: only Primary Owners and tenant administrators can get in, and only by emailed link.**
This is the state of a tenant where single sign-on has not been connected. Connect it under **Single sign-on**. Don't expect the Readiness page to flag this one, because the **Connect single sign-on** check shows only on the Finish step of the setup wizard. If no other check on the Readiness page explains the restriction, go to **Single sign-on** directly and see whether it is connected.